# Troubleshooting skills in Claude Cowork

A skill is a reusable playbook, stored as a folder, that Claude follows for a specific kind of work. The entries below cover situations that can come up once a skill is installed.

### You want to be clear about which skill Claude should use

Claude loads an installed skill automatically when it notices that the task matches, so naming the skill is not required. If you prefer to be explicit, name it in your request: "use the board memo drafting skill."

### The skill leaves out a step that matters

Tell Claude the correction and ask it to update the skill. A request can be as plain as "Add a step that flags any deal over $100K that slipped two stages — that always matters."

### A correction did not stick

Check whether you saved. After Claude updates a skill, you have to save it to keep the change.

### The output falls short of your team's standard

Look at the skill's references. These files are how Claude learns what "good" looks like for the work in question. They can be examples of good output, style guides, clause libraries, or the past work you would give a new teammate as the bar to match. If the skill lacks such material, give it to Claude and ask for an update, then save.

### You are unsure whether a skill works inside a project

It does. Skills behave the same way in any conversation, and that includes conversations inside a project. A skill built for variance analysis shows up whenever variance analysis is the task, in your default Cowork session as well as in a specific finance project.